**`CLAUDE_CODE_AUTO_COMPACT_WINDOW` combined with `autoCompactWindow`**

`CLAUDE_CODE_AUTO_COMPACT_WINDOW` is a variable that sets an auto-compact window in Claude Code, and it interacts with the `autoCompactWindow` field in a subagent's frontmatter. When both are set, the subagent uses the lowest of three numbers: its `autoCompactWindow` value, the model's context window, and the window the variable sets. Before v2.1.312, the frontmatter field had no effect while the variable set the window.